Calling `open()`, `writeFile` or `unlink` directly on a path that Claude supplied is unsafe, because `path` in the Claude API's text editor tool (`text_editor_20250728`) is untrusted model output. A value like `../../secrets.txt`, a symlink, an outside absolute path or an encoded `%2e%2e%2f` can point beyond the project root, and such requests are rejected. The handler relies on the language's built-in path utilities to canonicalize and then verify. In Python those are `pathlib.Path.resolve()` and `.is_relative_to(root)`:

```python
resolved = (root / path).resolve()
allowed = resolved.is_relative_to(root)
```